**The 30-day retention window for some Claude Science requests**

A 30-day retention period applies to some of the requests that the Claude Science desktop app makes, and its purpose is to support Anthropic's safety work. The requests affected are those sent to models Anthropic designates as Covered Models. Feedback that a member submits is a different case, because the feedback terms decide how it is kept. Standalone app access ended December 16, 2026, and for Enterprise on January 8, 2027.